The risk register for a tax-free hobby, a birdwatching trip planner, lists "model switch causes outage" as its top item. Meanwhile users report that itineraries drift after some switches, though every request succeeds.

The register names the wrong hazard. On the Claude API as of 2026-09-03, changing models mid-conversation does not fail a request. The exposure is that earlier `thinking` blocks, Claude's replayed reasoning, may go unused, and direction decides it:

- Claude Opus 5 to Claude Fable 5.1: the blocks are kept and read.
- Claude Fable 5.1 to Claude Opus 5: the Fable 5.1 blocks are left out of that call, and the dropped tokens are not billed.
- Back to Claude Fable 5.1: every block is read again, provided the client kept the history intact.

The entry should read "reasoning unavailable on downgrade turns," and the planner should keep all blocks in `messages`.